**Q: Who's talking right now? Which web Zoom Video SDK events cover that and audio changes?**

Two events appear for this in the web Zoom Video SDK example of the Zoom plugin, a partner-built Claude plugin in Anthropic's knowledge-work-plugins repository. The `active-speaker` event has an array as its payload. The example first checks that the array is not empty, then reads `payload[0].userId` as the active speaker. The `current-audio-change` event has a payload with `action` and `type` fields, and the example logs both. Both handlers are registered on the client after the session has been joined.

```javascript
client.on('current-audio-change', (payload) => {
  console.log('Audio change:', payload.action, payload.type);
});

client.on('active-speaker', (payload) => {
  if (payload.length > 0) {
    console.log('Active speaker:', payload[0].userId);
  }
});
```